**Do Managed Agents async tools need new status handling?**

*Before I enable async tools in Claude Managed Agents (beta header `managed-agents-2026-04-01`): which new event types or stop reasons must my handler learn?*

None. Async tools introduce no new status, stop reason or event type. What shifts is the timing of a thread's status changes.

A thread remains `running` whenever the agent is responding, one of its scripts is computing, or the server is executing a call. That stays true even if some other call is waiting for your answer, so a pending call doesn't always come with an idle thread. The session as a whole goes idle only once none of its threads is `running`.